Less copying and pasting between tabs was the result Anthropic promised from its usability improvements of February 5, 2026, which included drag-and-drop multi-file support and auto-compaction for long conversations. The same update brought pivot table editing, chart modifications, conditional formatting, sorting and filtering, data validation, and finance-grade formatting, along with better planning and clarifying of assumptions with users. These changes shipped with the Claude Opus 4.6 update to Claude in Excel.